**litigation-legal plugin: what sets up our house preferences, and what chases outside counsel for updates?**

Two different skills in Anthropic's Litigation Counsel Plugin (claude-for-legal repository) do those jobs. **cold-start-interview** builds the house practice profile, which persists across every matter and covers three areas: risk calibration, landscape and style.

```
/litigation-legal:cold-start-interview
```

**oc-status**, where OC stands for outside counsel, drafts weekly status-request emails across the whole portfolio, producing them as markdown and as Gmail drafts. The Gmail drafts depend on a Gmail MCP server, which isn't bundled and must be configured and authenticated in your environment. Without it, the skill falls back to markdown drafts in `oc-status/[YYYY-MM-DD]/[slug].md` that you send manually.